**Q: A colleague set up a scheduled task from a Claude conversation and later deleted the conversation. I figured that killed the task. Why is it still running?**

Deleting the conversation doesn't stop it. In the new unified Claude experience on Enterprise plans (Chat and Cowork unified), scheduled tasks and their runs aren't deleted with a conversation, and custom data retention doesn't cover them. That includes tasks created from a conversation, which keep running after the conversation is gone.

To stop them from running, an admin turns off Scheduled tasks in Organization settings. The setting works for the whole organization: scheduled tasks that execute remotely are disabled, and users can't create new scheduled tasks in the cloud.